**Feature index: which Claude for commerce example shows what**

The open-source Claude for commerce blueprint includes runnable examples for retail, travel, telecom and entertainment. Each pairs a customer storefront with a merchant portal for store operators, and all of them run on fictional data. Look up the capability you want to study, then open the example named beside it.

**Customer-side capabilities (storefronts)**

- Search, comparison, plans, cart, checkout and memory over the built-in components: *retail*
- Inventory bound to dates, with an itinerary component: *travel*
- Account context and a plan matrix: *telecom*
- Fee disclosures authored by the server: *telecom*
- Timed holds, waitlists and transfers: *entertainment*
- A venue map and all-in fee disclosures: *entertainment*

**Operator-side capabilities (merchant portals)**

- Daily digest with staged restocks and listing fixes: *retail*
- Occupancy calendar and rate moves over a date window: *travel*
- Plan mix and price moves that state the lines affected: *telecom*
- Protected regulated fees: *telecom*
- Event pacing and hold releases that add real capacity: *entertainment*
- Price moves that preserve fees: *entertainment*
- The analysis delegate running over a SQL view: *retail*

**About the analysis delegate.** The merchant agent explains business performance: why a metric moved, which segment drove the move, and how the business is pacing against a comparable period. The analysis delegate is an optional helper for that work. Its queries are read-only, and it runs them under a time and size budget.